**Decision guide: what each developer needs before Claude Code can use your provider**

When a developer signs in to your organization from Claude Code, the Enterprise Admin Console tells Claude Code where model requests go. That sign-in grants no access to the provider itself. Open the **Connection** page and find your case.

**A gateway.** Every developer must be able to sign in to the gateway.

**An Amazon Bedrock proxy with Identity provider sign-in (OIDC).** A proxy here means a server entered as the **Bedrock base URL** that isn't one of Amazon Bedrock's own endpoints. When **Credential kind** is **Identity provider sign-in (OIDC)**, every developer must be able to sign in to the proxy. They do so with `/login` in Claude Code, and AWS credentials aren't needed.

**In-app sign-in to Google Cloud.** The admin prepares it. Both options appear under **Vertex AI**:

| | **Interactive sign-in** (in-app Google) | **Workforce Identity** |
|---|---|---|
| Claude Code version | 2.1.340 or later | 2.1.345 or later |
| Account | Google account with access to your project | Identity provider account that your workforce pool gives access to your project |
| Terminal must reach | `oauth2.googleapis.com` | Identity provider and `sts.googleapis.com` |
| Browser must reach | `accounts.google.com` | Identity provider |
| Registration | None; Claude Code reuses the OAuth client created for Claude Desktop | Redirect URI for the terminal, if **Workforce Identity sign-in flow** is `browser` or empty |

On versions below those minimums, each developer supplies their own Google Cloud credentials. With the `broker` flow, Workforce Identity sign-in works in Claude Code only after you allow browser sign-in.

**In-app Entra ID sign-in.** The admin prepares this one as well.

**Any other cloud provider connection.** Each developer needs cloud credentials.